**A plugin link in VS Code that waits for a scope before installing**

Someone who receives a Claude Code plugin link for VS Code stays in control of the installation. Clicking it starts VS Code or brings it into focus, shows the Claude Code chat panel, and displays the plugins dialog at the point where the linked plugin's scope is chosen. No plugin is installed unless that person selects a scope. This is how the Claude Code VS Code extension treats its `install-plugin` URL, `vscode://anthropic.claude-code/install-plugin`.